After Claude has edited files in the Claude desktop app's Code tab, the review before a commit can be done by you or handed to Claude. Doing it yourself means clicking the indicator such as `+12 -1` and reading the diff view. Handing it over, so that Claude goes through the changes on its own, takes one entry in Claude Code Desktop's prompt box: `/code-review`.